On her third day answering customers for an online language school, Hana opens a ticket from a student who has written in several times before. She doesn't yet know the help articles well, and she doesn't want to ignore what the student said earlier.

Her school uses Gleap for support and has added the Gleap plugin for Claude. One of its skills, `draft-support-reply`, drafts a reply to a Gleap support ticket. The draft is grounded in two things: the help center and the customer's history. Those are the two things Hana lacks.

The skill is meant for requests to answer, reply to or respond to a ticket, or to write a customer response. Hana can ask Claude, "Reply to this ticket." She then reviews the draft, since the plugin sends replies only after the user approves them.